Suppose an application saves a Claude Messages API request to a database, loads it later, and sends it with a resumption token to continue the turn. If the database or the JSON library reordered the keys in `tools` or `output_config`, the request may fail even though no value was edited. Key order in those two fields must be preserved under the Resumable Messages beta, and a request that loses it can return `resumption_request_changed`.